Finance at a dental-charting software vendor is weighing two ways to pay for Claude API usage next year: move the spend onto a cloud marketplace account, or keep topping up prepaid credits with Anthropic. Meanwhile, the product team wants each clinic group to pay for the Claude usage it generates inside the product.

The second goal settles the first question. Linked billing, in beta on the Claude API, lets a product's customers pay through their own Claude organization. It requires that the developer's organization pay Anthropic directly for its API usage. Two arrangements qualify: prepaid credits and invoiced billing. An organization billed through a cloud marketplace can't bill customers this way.

The vendor therefore stays on prepaid credits, or uses invoiced billing from Anthropic, before someone with the Admin role registers the app in the Claude Console.